Keeping the beta tunnel certificate API out of a Claude Enterprise MCP tunnel install is possible. By default, the stack's `setup` component depends on that API as it handles the proxy's server certificate and the certificate authority (CA) that signs it. An organization linking its private Model Context Protocol (MCP) servers to claude.ai can avoid the dependency by bringing certificates itself, as long as the CA and the server certificate meet the tunnel's certificate requirements. This option is called using your own certificates.